**The Eon plugin for Claude**

Eon is a plugin listed in the Claude marketplace at claude.com/marketplace/plugins/eon. Its listing describes it as the Eon MCP server (MCP stands for Model Context Protocol), which "exposes the Eon AI agent tools and skills for multi-cloud backup, recovery, inventory, and onboarding." The page offers an "Add to Claude" button.

Two kinds of component come in the plugin. The first is a connector, also named Eon, which connects to mcp.eon.io. The second is a set of five skills, each written for one kind of task on the Eon platform:

- `aws-onboarding`
- `backup-policy-creation`
- `cost-explorer-query`
- `gcp-onboarding`
- `ransomware-remediation`

Four of these guide a procedure or build a plan, while `cost-explorer-query` answers questions. As the listing describes it, this skill responds to Eon customers who ask about their consumption of cloud resources. A question can be framed in GB/month or in USD/credits, and it can concern an account, a project, or a department. The services named are EC2, RDS, S3, Azure, and GCP storage, and the question can span any time range.

A customer could therefore ask how many GB/month one department consumed on S3 last quarter, or what a single project spent in USD on GCP storage over a year. Both requests combine a unit, an organizational scope, a service, and a period that `cost-explorer-query` is described as handling.